Players on a chess coaching site upload a game and ask the coach agent for a deep engine analysis, which takes minutes. Until the engine returns, a question like "what is this opening called?" gets silence.

Async tools fit this problem. They belong to the Claude Managed Agents beta (beta header `managed-agents-2026-04-01`). With them, the agent makes its tool calls from short scripts that it writes, so it can carry on with other work and respond to the player while the analysis call is open.

The developer has two jobs. The first is to set `async_tools` to `{"type": "enabled"}` when creating the session, since the setting can't be changed afterward and can add runtime and token costs. The second is to keep an event stream open and answer each tool call when that call's event arrives.